The policy-redraft skill of the regulatory-legal plugin (anthropics/claude-for-legal) accepts the gap to be closed in one of three forms. A `GAP-ID` leads Claude to load the entry from `~/.claude/plugins/config/claude-for-legal/regulatory-legal/gap-tracker.yaml` or the matter-level equivalent. A gap described in the user's message has Claude capture the requirement, the regulation and the affected policy. The third form is a diff summary pasted from `/regulatory-legal:policy-diff` output.